A developer running a recipe-suggestion app finds that Claude's answers are more thorough than most requests need, and the bill shows it. Her workaround is to route easy questions to a second model, which leaves her with two prompts to maintain.

The effort parameter on Claude Platform addresses this with one model. Effort governs how many tokens Claude spends on a response, so she can choose a point between thoroughness and token efficiency without switching models. Raising the level buys more capability at the price of more tokens. Lowering it sacrifices some capability, and responses come back faster and cheaper.

In the Messages API she sets the level per request through `output_config.effort`. For quick ingredient swaps, she can add `output_config={"effort": "low"}` to her Python SDK call. For planning a full week of meals, she sends a higher level to the same model.